`server.addr` illustrates how self-hosted Claude Managed Agents settings are named. The dot marks one level of YAML nesting, so the key is `addr` under `server`:

```yaml
server:
  addr: 0.0.0.0:8400
```

Every setting has a dotted key like this, and most have an environment variable too. The variable is `CMA_` followed by the key in capitals, with two underscores replacing each dot, which yields `CMA_SERVER__ADDR`. A variable wins over the settings file, and the file wins over the default.